CMEK (customer-managed encryption keys) affects which models offer structured outputs. In an organization with CMEK, Claude Opus 5.5 supports structured outputs and Claude Fable 5.2 does not. Requests that such an organization moves from `claude-opus-5-5` to `claude-fable-5-2` need `strict: true` and `output_config.format` removed, and the application's own code takes over validating the output.